Effort is the Claude API control for how much Claude Sonnet 5.5 thinks, and it affects how the model handles JSON answers to tasks needing a few steps of working out, such as applying a rule or totaling a document's figures. On these tasks the model often replies without thinking first, particularly at `low` and `medium`. Structured outputs, which hold the response text to JSON matching your schema, leave thinking as the only place to reason, so a skipped thinking step can reduce accuracy.